A university technology transfer officer inherits records for an old invention, and nobody wrote down the day the patent was granted. She is setting up the `/ip-legal:portfolio` skill from the IP Counsel plugin in Anthropic's claude-for-legal repository and asks whether it will estimate the fee dates anyway. It won't. US utility patent maintenance fees run from grant, so without that date there is nothing to compute from.

When an asset lacks the dates needed for computation, meaning no grant date for a patent or no registration date for a trademark, the skill tells Claude to do three things. It leaves the asset's `next_deadlines` list in `portfolio.yaml` empty, adds a note in the `notes` field, and lists the asset as `unknown` in the initialisation summary. She should fill in the missing date before relying on the skill's reports.